**When registry-browser applies**

The `registry-browser` skill, part of the Legal Builder Hub plugin in Anthropic's anthropics/claude-for-legal repository, states in its description when it should be used. Four user phrases are listed: "browse", "search skills", "find a skill for" and "what's out there for". The skill is also meant for the case where a user wants to add a new registry, a collection of community legal skills, to the watchlist of registries that it searches.